Two questions hold up a trend chart for a food-delivery startup's operations portal. Can the developer fetch last month's Claude Enterprise security results later, and could reading them daily cancel a sign-off that a colleague recorded on a control?

Both answers are no. A call to the Compliance API's Security posture endpoint, `GET /v1/compliance/organizations/{organization_id}/security_posture`, stores no result and ends no attestation, the record that appears in a control's `attestation` field. Each call evaluates the controls at that moment, so the chart needs its own history: save every response, keyed by `organization_id` and `evaluated_at`.

Reading does leave one trace. With a key for the parent organization or for a single organization on Claude Enterprise, a request that passes the key, scope and version checks without a query parameter records one `compliance_api_accessed` activity, whether it succeeds or fails.